The Get a Model endpoint of the Claude Models API (`GET /v1/models/{model_id}`) produces a response with two uses. First, it gives information about one specific model, including fields such as `display_name` and `capabilities`. Second, it resolves a model alias: when an alias is placed in the path instead of a model ID, the response shows which model ID that alias stands for.